**I'm mocking the file endpoints for integration tests. How many do I need to stub, and is upload on its own URL?**

Five, and upload shares its URL with listing. All operations of the Claude Files API live under `/v1/files`:

```http
POST   /v1/files                      # UploadFile
GET    /v1/files                      # ListFiles
GET    /v1/files/{file_id}            # GetFile (metadata)
GET    /v1/files/{file_id}/content    # DownloadFile
DELETE /v1/files/{file_id}            # DeleteFile
```

On the collection path `/v1/files`, the HTTP method decides the action: `POST` uploads a file and `GET` lists files. Your mock has to route on the method as well as the path. The Files API is out of beta, so no beta header is needed. Requests still carry `anthropic-version` and an API key.